/close-management is one of the close-week skills that ship with the Finance plugin in Claude Cowork. Its job is managing the month-end close process as a whole, which it does through task sequencing, dependencies and status tracking. It sits next to /journal-entry, the plugin's skill for preparing the journal entries themselves.